**I thought tool permission checks happened with no model involved. Can the `auto` policy add model requests for my Claude Managed Agents sessions on Bedrock?**

Yes, it can. `auto` is the permission policy under which a tool call can run without approval, wait for approval or be denied. When it applies, Claude Managed Agents on Amazon Bedrock (beta) may send additional model requests to evaluate the call.

This matters even if you never selected `auto`, because the agent toolset and MCP toolsets get it by default where it's available. AWS operates and bills the service, and the Charges section of AWS's guide to Claude Managed Agents explains how it charges for these extra requests.